Two architects at the same firm asked their IT administrator, Lena, why one of them had a Claude task running on his workstation while the other's ran in the cloud. The firm is on the Team plan, and both message boxes show two separate choices, **Chat** and **Cowork**.

Those separate options mark the legacy experience. On Team and Enterprise plans with that layout, Cowork sessions can run either in the cloud or on a member's computer, so seeing both is expected. The settings Lena needs are covered in "Manage Cowork on Team and Enterprise plans (Legacy)."

The picture differs where chat and Cowork are combined and the message box offers no such choice. There, tasks started in a conversation run in the cloud on every device, and new work meant to run only on a computer belongs in Claude Code in the desktop app.